Anthropic's road trip planner quickstart for Claude Managed Agents offers a guided setup in which the `claude` command reads `skill.md` and drives the rest of the process. A manual route also exists: run `ant auth login` (or put `ANTHROPIC_API_KEY` in `.env`), copy `.env.example` to `.env`, fill in `NATIONAL_PARK_SERVICE_API_KEY` and `WINDY_API_KEY`, run `./agents/setup.sh`, and start `npm run dev` at http://localhost:3000. The guided commands are:

```bash
cd managed-agents/roadtrip-planner
npm install
claude "walk me through setting this up"
```